Get Tunnel Certificate in the Claude Admin API takes two path parameters, and both are strings. `tunnel_id` is the ID of the Tunnel, and `certificate_id` is the ID of the Tunnel Certificate to retrieve. They appear in the URL in that order:

```
GET /v1/organizations/tunnels/{tunnel_id}/certificates/{certificate_id}
```

This MCP tunnel endpoint is deprecated, superseded by `/v1/tunnels` on the Claude API, and will be removed after a migration window.